**What `content_expires_at` promises, and what it doesn't**

The `content_expires_at` timestamp in a Safety Cases API (beta) message read marks when a flagged message expires. It falls no later than 28 days after the `created_at` of the message itself. For example, a message created at `2026-11-23T17:58:12.482913Z` shows `2026-12-21T17:58:12.482913Z`. Treat the value as an upper bound, since a message can become unreadable earlier. Keeping the Safety Case, the review that Anthropic sent you, open adds no time. Read each flagged message and store it when the case arrives.